A training coordinator is planning how marketing and finance staff will build their first agents, and she wonders whether to begin with timed jobs on their laptops. Brandon Fuller, CTO of ABC Legal, advises against that detour in Anthropic's August 17, 2026 customer story. ABC Legal spent real time building scheduled tasks and local routines before moving to Claude Managed Agents, largely because the product had only just launched in beta. His advice as of that story is to go straight to Managed Agents.

Fuller also says where to expect trouble. The hard part was getting business users comfortable with cloning a repo and working in Git and pull requests, more than anything about the AI itself. It worked, and fast, but it was a real hurdle, and he would like to see it made easier in the tooling itself.